A dance academy's developer refreshes the class-scheduling plugin by deleting it and uploading it again, which wipes its history and installation settings each time. The Plugins API for Claude Enterprise organizations has an endpoint that adds a build to the existing plugin:

```
POST /v1/organizations/plugins/{plugin_id}/versions
```

The Enterprise Admin API key needs the `write:plugins` scope. The body uses the two fields that plugin creation uses, `files[]` for the plugin's files and `release_notes` for a description of the change, and the response is the new version.

Two conditions apply to the target plugin. The organization must own it, and its marketplace must be a `manual` one. If the scheduling plugin was built by an instructor and is member-owned, the request is refused with `403`.